**Background compaction and the swap point**

Background compaction builds a summary off the critical path and swaps it into the conversation later. Under the Claude API's preserved-thinking check, which applies to models such as Claude Fable 5.2 and Sonnet 5.5 and later, the scheme fails for every turn produced above the swap point. The thinking in those turns was generated with the full history present, and the swap replaces that history. Without the `compact-2026-09-04` beta (on-demand compaction), background compaction has no append-only client-side form.